**New to this. If I have Claude working in the single agent loop kit repo, is it supposed to just kick off runs against a real model, or do I get a say first?**

You are meant to get a say. The CLAUDE.md in anthropics/single-agent-loop-kit points out that anything calling a real model spends money, and it gives Claude two steps to take before such a run begins. Claude is to tell you how big the run is, and then it is to get a yes from you. The file's own wording is short: "Say how big the run is and get a yes first." If you only want to check the plumbing, `KIT_MODEL=fake` runs the kit's example offline, though the scores from that mode mean nothing.